**Two chart settings that corrupt a PowerPoint file**

PowerPoint discards a combo chart and reports the file as corrupt when it meets axis ids that were never declared. `pptxgenjs` writes such ids if a series uses `secondaryValAxis`/`secondaryCatAxis` while the chart options lack `valAxes` and `catAxes`; both are required, each with two entries. Stacked bar and column charts have their own failure: placing data labels at `outEnd` corrupts the file, which leaves `ctr`, `inEnd` and `inBase` as the valid values of `dataLabelPosition` there. Both faults are documented in the `pptx` skill of Anthropic's anthropics/skills repository.